Customer support tickets need to be classified and then sent to the right place, and Claude can do both at scale. A team planning to use Claude for this sorting work on Claude Platform will find Anthropic's best practices for it in the use case guide named ticket routing.